**Q: Upgrading our agent to v1.0 of Anthropic's Python SDK. It relies on the tool runner summarizing history locally. Anything to change?**

Yes. Version 1.0 of the Python SDK removed `compaction_control`, the parameter that enabled client-side compaction, in which the SDK swaps a long history for a summary written by Claude. From v1.0 onward, the Python tool runner has no support for it.

You don't have to give up the tool runner. Server-side compaction at a token threshold works with it: take out `compaction_control` and pass the `compact_20260112` edit in the request's `context_management` parameter. Compaction then happens on Anthropic's servers. This is also the approach that Anthropic recommends over SDK compaction, for its simpler integration, better token usage calculation and lack of client-side limitations.